**Q: Something puzzles me. A long turn on our self-hosted Claude Managed Agents server eventually failed, and it seems the server made the same streamed model call several times through our buffering gateway. Why the repeats, and do they cost money?**

The repeats are retries, and they can cost money. When buffering in the model gateway holds a streamed reply for longer than `limits.stream_idle_timeout`, the server retries until the turn fails. That limit is 5 minutes by default. Each attempt might be billed, so one failed turn can mean several charges.

Turn off buffering in the gateway to stop this. If that isn't possible, turn off streaming, which requires the `gateway` provider with `inference.gateway.streaming` set to `false`.